**Missing background: who you are, what the job is, where you work**

A user's role, the purpose of their task, and the way their organization operates can feel too obvious to write down. Those details are obvious only to the person who lives with them. Anthropic's AI model Claude has none of that context, much as a contractor who was just hired would lack it. A marketing lead asking Claude for a product announcement, for instance, needs to supply the relevant background along with very specific instructions.